# Briefing: The Deal Desk Reference App

Deal Desk is workshop sample code in Anthropic's GitHub repository anthropics/cwc-workshops, in the `production-ready-agent` directory. It is a chat-first UI placed over a multi-agent mergers-and-acquisitions (M&A) research team, and it is built on the Claude Managed Agents API. In the app, a coordinator agent delegates work to four research sub-agents in parallel and produces a graded investment thesis.

**Status.** The code is not maintained and does not accept contributions. Every company and every financial figure in it is fictitious.

**Two apps.** The workshop ships two Next.js apps. Participants build in `starter/`, where the API route handlers are stubbed with TODOs. The `solution/` app is the finished reference: it is the same app as `starter/`, with every route handler in `app/api/` fully implemented.

**What differs.** Only the route handlers under `app/api` separate the two apps. The UI, the `lib` code and the config are identical in both. From inside `solution/`, this command shows the whole difference:

```bash
diff -ru ../starter/app/api app/api
```

**Running the reference.** Among the workshop's prerequisites is an Anthropic API key with the Managed Agents beta enabled. The solution app installs and starts with Bun, and it is then opened in a browser on port 3000:

```bash
bun install && bun dev
# open http://localhost:3000
```